**Who gets mentioned for a diagnosed failure**

Once a failure has been diagnosed in the incident channel, Anthropic's On-Call Kit lets Claude mention an owner only if one is on record for that failure class, under rule 12 of its CLAUDE.md. Company-blocking problems are escalated immediately. The record of owners starts as a draft that crosses CODEOWNERS with the people who actually responded, produced during the Mine phase of setup. The Interview phase then settles any conflicts, and every group handle listed has to be a real one. The resulting class-to-owner table is the routing tree in ONCALL.md.